**Which Java SDK release added `status` on tool results?**

Tool results gained a `status` field in the Anthropic Java SDK on 2026-12-09. That same change brought in the `wait_20261101` tool and added `async_tools` under `capabilities`, written as `capabilities.async_tools`. All three additions belonged to one feature, async tools, and they shipped together in version 3.19.0 of anthropic-sdk-java.